Cost, latency and results can shift after a switch from Claude Opus 5.5 to Claude Fable 5.2 even though no request fails. One cause is a changed default: requests that never named a thinking depth ran at `medium` on Claude Opus 5.5 and now run at `high`, a level above, on Claude Fable 5.2. To control this, test the levels again on your own evals, measure cost and latency afresh, and state the level you want in the `effort` parameter.